# Troubleshooting: the Remove RBAC Group Member call fails

**Symptom.** A request to the Claude API's beta endpoint `DELETE /v1/organizations/rbac_groups/{rbac_group_id}/members/{user_id}` does not return 200, and the User is still in the RBAC (role-based access control) Group.

**Read the error code first.** The codes specific to Remove RBAC Group Member are found in the response body, as the value of `error.details.error_code`. There are three of them:

| `error.details.error_code` | HTTP status |
|---|---|
| `rbac_group_grants_owner_access` | 400 |
| `rbac_group_owner_access_unconfirmed` | 400 |
| `sandbox_egress_restricted` | 403 |

A 400 status alone cannot separate the first two, since `rbac_group_grants_owner_access` and `rbac_group_owner_access_unconfirmed` share it. Only the value in the body tells them apart. Of the three codes, `sandbox_egress_restricted` is the one that arrives with a 403.

**If none of the three codes appears.** Like any method of the Claude API, this endpoint can also return the general HTTP errors, so a failure does not have to match a row of the table.

**Check where the group came from.** A group provisioned by an identity provider has the source type `"scim"`. The API cannot modify the membership of such a group, so this endpoint cannot remove a User from it, however the request is written.

**Check the organization.** Only Claude Enterprise organizations have the RBAC Groups API, and that limit covers this endpoint.